**Q: We're a nonprofit on a discounted Claude Team plan. I assume our included API credits are cut down to match the discount, and that each member gets a separate allowance?**

Neither assumption holds. Discounted Team plans, both Nonprofit and Scientists, earn the same Claude API credit as regular Team plans: each Standard seat contributes $20 USD a month and each Premium seat contributes $100 USD.

The per-seat amounts don't become individual allowances. They're pooled into a single monthly balance, and that pool has a ceiling of $500 USD. A team with four Standard seats and one Premium seat gets $180 USD. A team with six Premium seats would add up to $600, but the cap limits it to $500 USD.